**Q: New here. A teammate's notes tell me to look under Customize for connectors and skills, but in our company's third-party Claude Desktop I just see a Plugins page. Where did they go?**

They are on that page. In third-party (3P) deployments, Claude Desktop v18.57950.1 (2026-12-08) changed Customize to one Plugins page that lists plugins, connectors and skills together.

Despite its name, the Plugins page holds more than plugins. Open it and look for the connector or skill that your teammate mentioned. The notes may simply predate that release.